**`availableModels` and `modelPicker` rows**

The `availableModels` allowlist in Claude Code keeps applying to rows that you list in the `modelPicker` setting (v2.1.242 or later), the key that customizes the `/model` picker. Writing a model into `modelPicker` does not exempt it from that allowlist. Take care before adding a listed model to `availableModels`, because a specific model ID there narrows the wildcard entry for that model's family.